Marta sells handmade ceramics through a WooCommerce store, and she spends most evenings answering customers. Some write about orders they have already placed, and others ask questions before buying. She uses Claude and wonders whether a ready-made add-on exists for this kind of work.

The Claude marketplace on claude.com lists a plugin called WooCommerce Customer Support by Chatway. Its stated purpose is managing WooCommerce customer support and sales inquiries with AI, so it covers both kinds of message that Marta receives. The plugin works with customer conversations held in Chatway.

To get it, Marta opens the listing at https://claude.com/marketplace/plugins/woocommerce-customer-support-by-chatway and selects "Add to Claude". The listing points to https://chatway.app for more information.